When Claude Tag says that Amplitude returned HTTP 429, three responses help: shorten the date range, remove a group-by, or wait and ask again. A query costs more against the project's hourly budget when it covers more days or segments, and other API clients on that Amplitude project spend from the same budget as Claude. Concurrent requests are capped as well. The 429 is a rate-limit error, produced by Amplitude's per-project rate limits on its REST APIs.